Organization settings > Connectors is where a Claude organization owner adds a Databricks connector. The owner clicks "Add" (or "Add connector") and chooses the custom option, then selects "Web" if "Web" and "Desktop" appear. Next, the owner enters the integration URL for the Databricks workspace, names the integration, and follows any prompts to finish. Beforehand, a Databricks workspace admin must turn on Managed MCP Servers on the workspace Previews page and, if incoming IP addresses are restricted, allow Claude's.